Suppose a process engineer names a piece of plant software during setup, and the Claude for Manufacturing plugin's list of known systems has no entry for it. She wants to know whether a link that turns up can be trusted.

The connector options step of the `onboarding` skill handles a missing registry row by telling Claude to search for a vendor-published MCP server. A result counts only if it is on the vendor's own domain or is linked from the vendor's own documentation. For an accepted result, Claude is to report the vendor, the URL, and the documentation page it came from. Any beta, preview or labs label is reported exactly as the vendor states it. The engineer can then see where the address was found and whether the vendor marks the server as unfinished.